Broken images on a scheduled social post can come from attaching the wrong kind of link. Thumbnails returned in an autofill response expire within minutes, so a post that uses one ends up with a broken image. A permanent export URL avoids the problem, and that is the only kind of asset URL allowed on a staged post under the social-content-engine skill, which Anthropic includes in its Small Business plugin.